**The failed attempt is missing from the Console**

A bike-share operator's feedback summarizer cannot get a Claude API token, and its developer finds no trace of the attempts on the Console page that lists recent sign-ins. He suspects the requests never left the cluster.

The page is the Workload Identity Federation authentication history, and an absent entry is itself a clue. The HTTP status returned by `POST /v1/oauth/token` decides how to read it:

- **`400 invalid_request_error`:** the request was rejected before the federation rule's organization was confirmed, so no history entry is written. The response message names the problem directly, so he should read the body.
- **`401` with no matching entry:** this usually means Anthropic did not recognize the `federation_rule_id`.

His logs show 401, so the next step is comparing the `fdrl_...` ID that the summarizer sends with the rule ID in the Claude Console.